A meeting-notes app occasionally produces an odd summary, and its C# developer wants each log line tied to the exact API call behind it. So far the logs hold only timestamps, which are hard to match when several summaries run at once.

The Claude C# SDK exposes the request id as `RequestID` on the raw response. The raw response is the HTTP response returned when `WithRawResponse` is placed right after the client. The app can log the id and then call `Deserialize()` to obtain the usual `Message`.

```csharp
using var response = await client.WithRawResponse.Messages.Create(new MessageCreateParams
{
    Model = "claude-opus-5-6",
    MaxTokens = 1024,
    Messages = [new UserMessageParam { Content = "Summarize these notes." }],
});

Console.WriteLine(response.RequestID);

Message message = await response.Deserialize();
Console.WriteLine(message.ID);
```

Two identifiers appear in this code. `response.RequestID` is the request id, while `message.ID` is a property of the deserialized message.